A bookkeeper only wants to look up a few past orders from one store, while her brother wants to manage several store accounts and the brands that receive his purchases. They wonder whether they should log in the same way.

Subtotal: For Shoppers, the Claude marketplace plugin that connects Claude to a shopper's purchase history, offers two ways to sign in. Users sign in to Subtotal with their email. They can instead sign in with a retail account, which gives read-only access to that one store.

The retail-account option fits the bookkeeper, since she needs to read purchases from a single store and nothing else. Her brother should sign in with his email, because a retail-account sign-in would limit him to read-only access and to just that one store.